Pinterest Ads by Markifact is a plugin listed in the Claude marketplace. It brings Pinterest advertising work into Claude, where a user can create Pinterest Ads, manage them and report on them. The plugin comes from Markifact and is built on Markifact's Pinterest Ads MCP. Its listing states that every change made through the plugin waits for the user's approval.